A console log should not show a "Thinking:" label with nothing after it. When Python code prints a Messages API response that uses interleaved thinking, meaning Claude's thinking between tool calls, a condition on the match arm passes over thinking blocks whose text is empty:

```python
for block in response.content:
    match block.type:
        case "thinking" if block.thinking:
            print(f"Thinking: {block.thinking}")
        case "tool_use":
            print(f"Tool call: {block.name}")
        case "text":
            print(block.text)
```

Tool calls are logged through `block.name` and ordinary text through `block.text`. The skipping is done by the guard `if block.thinking`.